**Why an old GitHub name can pass a Claude Tag Bundle update**

An old name that something else now holds, and that you may add, can succeed in several ways. Sending it beside the current name works. So does sending it once a later list change has made the Bundle store the new name, or after the original repository's deletion or transfer. The middle name of a twice-renamed repository passes if its stored name wasn't updated in between. An `owner/*` entry passes when a different connected GitHub organization claimed the name. These five exceptions belong to Update Bundle Repositories in the Claude Tag API (beta, Claude Enterprise only).